How will Anthropic know which account at the vendor belongs to her company? A developer at a ceramics manufacturer wonders this after opening the link sent by the maker of its Claude-based SQL helper, and she considers emailing her vendor username to someone.

Anthropic's Verification Portal has a button for it. Once signed in to the company's organization, she clicks **Link profile**, which links that organization to her user profile at the vendor. This happens first. Then she opens **Enterprise Frontier Safeguards**, a beta program, from the programs that the portal offers, and starts the application.

The form may ask how the company is applying. The portal calls a vendor a platform or partner, so the right answer is **From a platform's link**. A company that Anthropic has already approved still links its organization this way but skips the application.